**A handover conversation about Claude Tag and Enterprise Grid**

Priya is taking over Daniel's scripts for the Claude Tag API (beta, Claude Enterprise organizations only).

**Priya:** Our Slack defaults turn Claude off, and neither this channel nor its workspace stores `enabled`. Why does my read show `true`?

**Daniel:** You passed `include_inherited=true`, which returns what applies after inheritance, so `enabled` and `guest_policy` can't be `null`. The default, `false`, shows only stored values, with `null` for anything unset. Every `GET` for channels or workspaces takes that parameter. Java and PHP spell it `includeInherited`, and C# and Go use `IncludeInherited`. What's the source type?

**Priya:** `slack_grid_channel`.

**Daniel:** Then the same channel is set up under another workspace of our Grid and stores `true` there. That overrides the Slack defaults when neither nearer level sets `enabled`. No other setting travels that way.

**Priya:** My parser found no `slack_channel_id` on it.

**Daniel:** That type uses `slack`, which holds Slack's own `workspace_id` and `channel_id`. `slack_channel_id` belongs to `slack_channel` and to `slack_parent_channel`, a code channel's parent. `slack_workspace` has `slack_workspace_id`, and it can also mean settings stored on the workspace's Grid. ID fields are never `null`, but `slack_default` and `default`, the built-in default, don't have one.

**Priya:** So Claude is on in this channel?

**Daniel:** I wouldn't promise that. In channels shared across workspaces, Claude might follow the Slack defaults alone, and no response reveals it.

**Priya:** It has no guests, so I can ignore the guest policy at least.

**Daniel:** Not here. The policy's guest restrictions can apply with no guest when a channel is shared across an Enterprise Grid or through Slack Connect.